# Troubleshooting: Surprising Log Output with Programmatic Tool Calling

Programmatic tool calling (PTC) is the Claude API feature in which Claude writes code that calls tools from the code execution environment. Its logs can look odd at first. Each entry below compares a symptom with the example run in the Claude Cookbook PTC tutorial (November 24, 2025, Anthropic Python SDK, model `claude-sonnet-4-6`), which completed these steps normally.

**A response shows zero tokens.** The tutorial's run had one too. The response made up only of eight `get_expenses` calls from the code execution environment listed 0 tokens in, 0 out and 0 total, and the run went on to print the expense totals.

**Parallel calls are not in list order.** In the example, the calls for eight employees appeared as ENG007, ENG005, ENG008, ENG006, ENG003, ENG004, ENG002 and ENG001. The agent loop handled this by copying each call's ID into the `tool_use_id` field of its `tool_result`, then returning every result in a single user message.

**It is unclear whether a call was programmatic.** Print `block.caller["type"]` for the `tool_use` block. The value `code_execution_20250825` means that Claude's code made the call, and the loop labeled all eight calls as PTC on that basis. The value `direct` means that the model called the tool itself.

**The container's expiry time keeps changing.** A new timestamp did not mean a new container. Two consecutive responses logged the same code execution container with a slightly later expiry:

```text
[Container] ID: container_011CVSAwq5J4vNPi3A4P2Rwh
[Container] Expires at: 2025-11-24 05:41:17.467494+00:00

[Container] ID: container_011CVSAwq5J4vNPi3A4P2Rwh
[Container] Expires at: 2025-11-24 05:41:19.266670+00:00
```